# How to give Claude Desktop on 3P its own storage folder

Claude Desktop on third-party (3P) and standard Claude Desktop, where users sign in to claude.ai, can both be used from one OS user account unless the device is restricted to one deployment mode. By default the two modes write live artifacts, scheduled tasks, and project files to the same place, `~/Claude/`, and each mode lists only the items that belong to it.

## Steps for the user

1. In Claude Desktop on 3P, open **Settings > Desktop app**.
2. Find **Storage folder** and click **Change**.
3. Choose the new location.

## What the app does

Everything in the current folder is copied to the new location, and that includes the standard mode's files. The old folder is not removed.

## What stays shared

An administrator can't make this change with a configuration key, because no key moves `~/Claude/`, `~/.claude/`, or `~/.claude.json`. These three locations remain shared between the modes on a device with the migration to Claude Enterprise turned on, where standard Claude Desktop also copies the migrated data. Since they belong to the user's home directory, every OS user account has its own copy of each.

App logs are mixed too. A diagnostic report, and the `.zip` file produced by **Help > Troubleshooting > Show Logs in Finder** (on Windows, **Show Logs in File Explorer**), contain log lines from both modes, regardless of the mode in which the user creates them.